Before a banking pitch deck goes to a client, four things can be checked: whether its figures agree from slide to slide, whether its narrative matches its data, whether its wording meets investment banking standards, and whether its visuals and formatting hold up. Anthropic covers these four checks in one skill for Claude. That skill is ib-check-deck, also headed "IB Deck Checker", and it sits inside the Pitch Agent plugin of the anthropics/financial-services repository on GitHub.